A contractor asks how much he is late paying his suppliers, and the answer comes back below zero. He knows there are unpaid bills on his desk, so the number makes no sense to him.

Trap 6 of the QuickBooks report traps file in Anthropic's Small Business plugin explains the cause. An accounts payable (AP) aging report sorts what a business owes into buckets by age. The call `qbo_accounting_get_ap_aging_summary` subtracts a vendor's credits, meaning credit memos, overpayments and returns, inside those buckets instead of showing them separately. One vendor with a large credit can drag a whole bucket negative, and the report's overdue total goes with it. The file's example is an overdue total of USD -10,976.21.

The contractor's real overdue amount comes from `qbo_accounting_get_ap_aging_detail`, by totalling the bill rows and keeping credits apart.